A ticket on the board of a veterinary scheduling company reads only "get the Claude calls out of the sandbox." The developer assigned to it wants subtasks and a clear finish line.

For a `limited` cloud sandbox in Claude Managed Agents (beta), where the Claude API rejects some calls from sandbox code, the work splits into six steps:

1. Find the keys, and the code that calls the Claude API with each one.
2. Check which organization owns each key.
3. Write the list of calls to move.
4. Move those calls out of the sandbox.
5. Remove every API key that another organization owns from all the places searched in step 1.
6. Run the step 1 search again.

The ticket closes when the repeated search shows two things: no sandbox code makes a call from the list, and no other organization's API key remains.